**Q: Can a custom role give one trusted team a connector tool that's blocked for the rest of our Claude Enterprise organization by policy?**

No. The per-tool policy that you set for each connector under Organization settings > Connectors is the ceiling. For every tool, Claude compares the member's role grant with this organization-wide policy and applies the stricter of the two. Role grants can narrow access within the policy but never widen it. A tool that the policy sets to "Blocked" stays blocked whatever the role says, and a policy of "Always ask" combined with a role grant of "Always allow" results in "Always ask." To give only one team access, loosen the policy and block the tool on the other custom roles. Role restrictions reach only members set to "Custom."